**Q: Could Zoom's Reports API drive a dashboard showing who is in a meeting right now?**

It isn't suited to that. The Zoom plugin's guide "Retrieve Meeting Details and Subscribe to Events", in anthropics/knowledge-work-plugins, warns that the Reports API only provides historical data after a meeting ends. The guide also says it has no WebSocket or webhook integration and is not suitable for real-time monitoring.

Its intended uses, according to the guide, are auditing, analytics and compliance. A report of who attended a meeting that has already finished fits those uses. For a live view, the same guide rates WebSockets as best for real-time dashboards, and those events are account-level, so your handler filters them by meeting ID.